Hiro leads engineering at a three-person logistics venture and likes to read before he runs anything. He wants to know what building blocks and limits exist, and what other people have built.

The repository anthropics/launch-your-agent, home of a Claude Code skill for building on Claude Managed Agents (CMA), includes material for each question:

- `cma-primitives.md` is an inventory of CMA primitives and limits, taken from the public docs.
- `interview-to-config.md` gives background on how interview answers map to CMA primitives.
- `examples-bank.md` holds sourced example agents and production proof points.
- `ui/` contains an example overview page and build sheet.

For building blocks and limits, Hiro opens `cma-primitives.md`; for what others have built, `examples-bank.md`. Because the skill begins by interviewing him, `interview-to-config.md` shows how his answers will map to primitives.